Summary chart rendering in the claude-api skill's full eval viewer can go wrong in two ways. One affects the y-axis: ticks should be short, readable numbers, and a value such as `6.838607594936709` shows that a formatter is missing. The other affects direction. Latency, cost and error rate are lower-is-better metrics, and a chart or colour scale that presents them as higher-is-better gives the reader a backwards first impression.